**Lecture notes: why separate conversations over one filesystem suit delegation**

*Topic:* multiagent sessions in Claude Managed Agents, a beta feature (header `managed-agents-2026-04-01`).

**The unit is the session thread.** Every agent gets one: an event stream with a conversation history that other agents don't share. The session-level stream is called the primary thread, and the agent that the session runs reports there. Further threads are created at runtime by delegation and by workflow runs.

**Isolation stops at context.** All agents in the session work in one sandbox, on one filesystem, with the same vault credentials. A file that a test writer saves is on the same filesystem the reviewer uses, yet the reviewer's history contains none of the test writer's conversation.

**Subagents remember.** A subagent's thread is persistent, so the lead can return to a reviewer it called earlier, and the reviewer retains all of its previous turns.

**Where this pays off.** Good candidates are complex tasks spanning several surfaces, or goals made of multiple well-scoped tasks. Three patterns recur:

- *Parallelization:* search several sources or analyze separate files at once, then synthesize.
- *Specialization:* route to focused agents, such as one for security and one for documentation, instead of a single agent carrying every capability.
- *Escalation:* pass a subset of complex subtasks to a more capable agent or model.

**Setting up specialization.** When defining the lead, list the saved specialists in `subagents.predefined_agents` within its `multiagent` block (type `multiagent_20261001`, which Amazon Bedrock doesn't accept). Then use the system prompt to say who handles what. An "Engineering Lead" agent does it in two sentences: "You coordinate engineering work. Delegate code review to the reviewer agent and test writing to the test agent."